The wage-hour-qa skill belongs to the employment-legal plugin in Anthropic's GitHub repository anthropics/claude-for-legal. It provides jurisdiction-aware wage/hour and employment Q&A, covering classification, overtime, meal and rest breaks, leave and final pay. Each answer is meant to apply to one specific state or country. The skill calls for the controlling rule to be researched and cited rather than stated from memory.